**How do I separate Claude's reasoning from its answer in Python?**

*With extended thinking on Claude Sonnet 5.5, `response.content` is a list, and calling `.text` on every item doesn't get me the reasoning. What's the right way to read it?*

Check `block.type` first, because each kind of content block keeps its payload in a different attribute. A `"thinking"` block stores reasoning text in `block.thinking`. A `"text"` block stores the final answer in `block.text`. A `"redacted_thinking"` block, which is reasoning that came back encrypted, stores its content in `block.data`.

```python
for block in response.content:
    if block.type == "thinking":
        print(block.thinking)
    elif block.type == "redacted_thinking":
        print(len(block.data))
    elif block.type == "text":
        print(block.text)
```

On Claude Sonnet 5.5, `block.thinking` is empty unless the request asks for it, for example with `"display": "summarized"`, since `display` defaults to `"omitted"`.